Part of Devraj's job as a security engineer is reading accepted Model Context Protocol (MCP) proposals and noting which ones bear on security. He reaches one about how community groups are run and must decide how to categorize it in his tracking sheet.

The proposal is SEP-2149, "MCP Group Governance and Charter Template", a Process SEP created 2025-01-15 with Final status. It sets governance rules and a charter template for Working Groups and Interest Groups, and it states that it has no direct security implications. It does claim an indirect benefit: clear authority delegation and decision processes support security by ensuring that decisions are made at appropriate levels with proper accountability.

Devraj can record it as having no direct security implications, with a note on that indirect support. For authoritative protocol requirements he should consult the current MCP specification and its changelog, because SEP-2149 is a historical record.